`baseline` is the directory for the original version of a Claude app in an eval built with `/claude-api build-eval`. As long as it is the only variant, the eval is complete with the two outputs that the runner writes: `results.jsonl` for per-case scores, perf and tags, and `traces/` for per-case transcripts. `change.md`, `change.patch` and the before/after snapshot pairs are for non-baseline variants. They start to matter as soon as a `v1/` directory is added, by hand or by `/claude-api hillclimb`.